**Q: New to this. If I fix a typo in a tool's description, should chats already in progress get the corrected text?**

That depends on whether you have the `inline-tools-2026-09-15` beta. Claude API models with preserved thinking, such as Claude Sonnet 5.5, record the `tools` set in each `thinking` block's `signature` and check it when the transcript returns, so editing a definition in place is an edit to the conversation. Without that beta, the recommendation is to freeze each tool's text for the life of the conversation and replay the same text on every request. In-progress chats keep the typo, which is stale but valid. Where `inline-tools-2026-09-15` is available, send the changed definition by value instead of freezing it.